**Listing Claude models with a gcloud access token**

With a project ID in `ANTHROPIC_GOOGLE_CLOUD_PROJECT`, a workspace ID in `ANTHROPIC_GOOGLE_CLOUD_WORKSPACE_ID` and a token from gcloud, this command returns the available Claude models:

```bash
curl https://claude.googleapis.com/v1/projects/$ANTHROPIC_GOOGLE_CLOUD_PROJECT/locations/global/workspaces/$ANTHROPIC_GOOGLE_CLOUD_WORKSPACE_ID/invoke/v1/models \
    -H 'anthropic-version: 2026-10-21' \
    -H "Authorization: Bearer $(gcloud auth application-default print-access-token)"
```

Both IDs go into the URL path, and the shell substitutes the gcloud token into the `Authorization` header when the command runs. That combination of URL and token is how the List Models method is called on Google Cloud (Anthropic managed).